Why does a Messages API request that uses Agent Skills need the code execution tool? Skills, Claude's packages of instructions and resources, run inside the container belonging to that tool, so the tool has to be part of the request. With it included, the developer says which Skills are wanted by giving a `type` and a `skill_id` for each one. Those entries go in `container.skills`.